Debate coaches have given a developer two firm requirements for a practice app: every claim drawn from a linked article must point back to that article, and one question may trigger no more than five page reads. The developer was leaning toward Managed Agents.

Those requirements point to the Messages API instead. The web fetch tool, which retrieves webpages and PDFs for Claude, exists in both products, but Managed Agents does not offer `citations`, `max_uses` or `cache_control` for it. On the Messages API, the first two go on the tool definition, here in the Python SDK for a request to `claude-opus-5-6`:

```python
tools=[
    {
        "type": "web_fetch_20250910",
        "name": "web_fetch",
        "max_uses": 5,
        "citations": {"enabled": True},
    },
]
```

`max_uses` caps the number of fetches, and going past it returns the `max_uses_exceeded` error code.